A language school keeps separate Claude Console workspaces for testing and for production. Its developer, building a lesson-planning agent, expects to see the private link to the curriculum server among the choices, but it isn't offered.

That link is an MCP tunnel, in research preview on Claude Platform. In the Create session dialog box for Claude Managed Agents, after choosing **Create new agent**, clicking **MCP server** under **MCP servers** adds a card. Tunnels appear at the top of that card's **Select a server** dropdown.

Two conditions decide whether a tunnel is listed. It must belong to the workspace currently selected, since tunnels are workspace-scoped, and it must have an active CA certificate. The developer should first check the sidebar's workspace picker, in case the tunnel was created in the testing workspace, and then look at **Certificates** on the tunnel's detail page.